A game studio brings contract artists into several Slack channels as guests. Lena, the administrator, wants Claude to reach the studio's AWS storage in those channels and would rather not configure each one by hand. She tried a channel rule, and it didn't work.

In Claude Tag, the AWS role is a federated connection, delivered through the bundle that holds it. Her **How should Claude work in channels with guests** setting is **Full access**, and these channels are neither in Slack Connect (shared with another company) nor shared across Enterprise Grid workspaces. Under those conditions, the bundle can be attached to the channel, its workspace, or the **Slack** page. A channel rule isn't enough.

Lena can attach the bundle once to the workspace, without limiting it to certain kinds of channel. Claude can then use the role for anyone it answers there, guests included.